**Code review: citing an uploaded file with the Claude Python SDK**

The change under review moves a summarizer from inline documents to the Files API, which stores an uploaded file so that requests can reference it by ID. Citations remain enabled so that Claude's summary points to supporting passages.

```python
cited_response = client.messages.create(
    model="claude-opus-5-6",
    max_tokens=1024,
    messages=[{
        "role": "user",
        "content": [
            {
                "type": "document",
                "source": {"type": "file", "file_id": file_id},
                "title": "Document Title",
                "citations": {"enabled": True},
            },
            {"type": "text", "text": "Summarize this document."},
        ],
    }],
)
```

**Source shape: approved.** A `file` source with a `file_id` is correct, and this one shape serves both plain text files and PDFs. Confirm that the variable `file_id` holds the `id` returned by the upload.

**Markdown and CSV inputs: change requested.** The upload step should state the content type `text/plain` explicitly for .md and .csv files. They are plain text already, and that content type is how they can be uploaded for use as documents.

**Office inputs: change requested.** The intake code also accepts .docx and .xlsx files, which the `document` block doesn't support. Turn them into plain text and place that text directly in the message content.

**Citation rendering: note.** When the uploaded file is plain text, expect citations of type `char_location`. The renderer should read `cited_text`, `document_index`, `document_title`, `start_char_index`, and `end_char_index`. The start index counts from 0, and the end index points one past the last cited character.